**Is the `ant` CLI worker equivalent to the SDK workers for self-hosted Claude Managed Agents sandboxes? I planned to use it with webhooks and my own custom tools.**

They overlap, but your plan needs an SDK worker. The `ant` CLI worker can't be triggered by webhooks, and it has no support for custom tools. The Python, TypeScript, and Go SDK workers handle both.

| Capability | `ant` CLI | Python, TypeScript, Go SDK |
| --- | --- | --- |
| Always-on polling | Yes | Yes |
| Sandbox per session | Yes | Yes |
| Webhook-triggered | No | Yes |
| Custom tools | No | Yes |

For continuous polling or a fresh sandbox for each session, either kind of worker in this beta is suitable.